When someone leaves a Claude Console organization, a script can offboard them over the Admin API, unless that person is an admin, whom the API can't remove. The Anthropic Python SDK (1.1.0 or later) method for offboarding is `client.beta.organization.users.remove()`. For a member who stays but needs different access, such as a move from `user` to `developer`, pass their id and the new role to `users.update()`:

```python
member = next(iter(client.beta.organization.users.list(email="new.teammate@example.com")), None)
if member:
    client.beta.organization.users.update(member.id, role="developer")
```